**Claude Code hook events that disregard exit code 2**

These Claude Code hook events can't be blocked, and each handles a hook's exit code 2 as follows:

| Hook event | Result |
| :- | :- |
| `StopFailure`, `Interrupt` | Output and exit code are ignored, except `terminalSequence` |
| `Notification`, `Setup` | Exit code and stderr are ignored |
| `InstructionsLoaded` | Exit code is ignored |
| `DirectoryAdded` | Stderr goes to the debug log; the directory is already added |
| `MessageDisplay` | The original text is displayed |